# Network hosts that Claude Code needs under the HIPAA configuration

A Claude Enterprise organization preparing for the HIPAA configuration, the setting for organizations that have a Business Associate Agreement with Anthropic, must let Claude Code reach a set of hosts through its proxy and firewall. All of the traffic is HTTPS on port 443. Rules should allow each whole host, not individual paths on it.

The central host is `api.anthropic.com`. It carries Claude API requests and telemetry, and it also delivers the organization policy that tells Claude Code the HIPAA configuration is on.

A second group handles identity. Sign-in and token refresh use `claude.ai`, `claude.com`, and `platform.claude.com`. Browser sign-in adds `assets-proxy.anthropic.com`, `hcaptcha.com`, `*.hcaptcha.com`, `captcha.claudeusercontent.com`, and `challenges.cloudflare.com`. An organization that uses single sign-on also allows `sso.claude.com` and `api.workos.com`. One more host, `auth.workos.com`, is needed when the identity provider's single sign-on settings use it.

Two hosts serve particular features. The native installer and its updates come from `downloads.claude.ai`, and connectors from claude.ai rely on `mcp-proxy.anthropic.com`.

These hosts are not the complete list for every environment. Browser sign-in can need more hosts than the ones named here. Installs made with npm or Homebrew check other hosts for updates, and optional features such as plugin installs have hosts of their own. Claude Desktop needs additional hosts for the Code tab and for Cowork, so an organization that uses the desktop app has further entries to add.